**Design note: literature validation after a gene expression analysis in Claude**

*Purpose.* A list of enriched genes does not show which results are already known. Literature validation is a follow-up step in which Claude searches PubMed and distinguishes well-documented findings from novel discoveries. The researcher uses that split to identify the most promising directions for further work.

*Roles.* Claude acts as a research partner. It handles the computational bioinformatics and the synthesis of published research, and the researcher contributes domain expertise. The shared aim is to move from patterns in gene expression data to testable hypotheses about biological mechanisms.

*Condition.* The paper-level work depends on Claude being connected to PubMed. With the connection in place, Claude can access the papers themselves, extract specific experimental details, and find citations that a researcher could overlook.

*Shape of the request.* A useful follow-up picks one theme from the earlier results and asks for expected versus new. After a comparison of adult and pediatric liver, it might say:

```
Focus on the extracellular matrix and its remodeling in the pediatric
liver. Look at the ECM and remodeling proteins and explore the literature
in PubMed. Clarify citations for well-understood matrix proteins versus
ECM components with no currently known function in developmental or
pediatric liver.
```

*Traceability.* Claude provides a reference link for each article it mentions and identifies specific sections for further review. The researcher can open those links, read the passages directly, and judge whether a gene belongs among the established results or the candidates for a new hypothesis.